# Groups and Metrics in the Claude API's Usage Analytics

The Claude API has a beta endpoint, among its organization analytics endpoints, for examining token usage. It is titled "Get Token Usage By Dimension", and it is called with an HTTP GET request:

```
GET /v1/organizations/analytics/usage
```

The endpoint reports token usage across a date range and breaks that usage out by dimension. Two object types describe a usage row, and each answers a different question about it.

The first is `BetaAnalyticsUsageGroup`. It holds the dimension values that one usage row is broken out by, so it answers the question of which slice of usage the row represents. One rule governs all of its values: each is null unless its dimension is in `group_by[]`. A dimension that was left out of `group_by[]` therefore shows up in the group as null.

The second is `BetaAnalyticsUsageMetrics`. It holds the token usage of one row, so it answers the question of how much was used. Its scope is a single row, the same scope as the group object's.

Reading a row means pairing the two. The group object supplies the labels, and the metrics object supplies the token usage that belongs to those labels. A developer who finds a null among the dimension values in `BetaAnalyticsUsageGroup` should first check whether that dimension was included in `group_by[]`, since leaving it out is enough to produce the null.